Staging and production live in separate Claude Platform Workspaces at a freight-tracking company. An engineer submits shipment-note summaries from production with the Message Batches API, which processes Claude requests asynchronously, then tries to fetch the output with a reporting script that runs against staging. The script cannot reach the batch.

This is Workspace isolation. A Message Batch and its results stay inside the Workspace where the batch was created. Only API requests in that same Workspace can access them, along with users who have permission to view Workspace batches in the Console. The reporting script therefore has to make its requests in the production Workspace.

A colleague with viewing permission could look in the Console instead. Downloading there depends on a setting, though: Console downloads of batch results can be disabled for the whole organization or for an individual Workspace.